For an application that calls Anthropic directly rather than through a cloud provider, answers with traceable supporting passages need only the Messages API. A handbook Q&A tool, for example, can send the handbook as a `document` block, enable the feature on it, and get back text blocks linked to the passages that support them, whichever Claude model it uses. On the first-party Claude API this feature, citations, has the status Available for all models.